If large uploads in a Claude Enterprise organization are followed by prompts and files failing or going uninspected, check whether the Inference hooks AI security server refuses big request bodies. With beta file checks and **Send file content** turned on, each refusal answered as HTTP `413` is a failure, and enough of them trip the circuit breaker that stops enforcement. **Failure handling** decides which outcome users get. Have the server take the full request size, or else keep file frames below its ceiling by lowering **Largest file size (MB)**.